**The WorkOS plugin for Claude comes with two skills, right? One general and one for widgets?**

Yes, that's right. The WorkOS plugin in the Claude marketplace includes exactly two listed skills, named `workos` and `workos-widgets`. The first, `workos`, covers starting new AuthKit setups and is meant for requests about a WorkOS docs URL, term or dashboard field. The second, `workos-widgets`, is narrower: it is meant for implementing, embedding or debugging a WorkOS Widget, such as the User Management or User Profile widget. Both names appear under "What's included" on the plugin's marketplace listing.